**Prices, signatures and accountant packets remain human calls**

Setting a price, signing an agreement or choosing what goes to the accountant is for an owner and their professionals to settle. Claude's part is the groundwork: it can draft a priced proposal, summarize a contract or write a close packet, then lay out its findings for review. That division of labor is how the Claude Small Business plugin (Pro, Max, Ultra, Team or Enterprise plan) is meant to be used.